During a busy sale weekend, a security lead named Tunde is tired of clicking between charts and matching up records by hand each time someone asks whether a burst of traffic is legitimate. He would rather type the question and read an answer.

The Fingerprint connector for Claude, also called the Fingerprint MCP Server, addresses this for Fingerprint customers. According to Fingerprint's listing, the connector lets users query Fingerprint's device intelligence data conversationally, with no dashboards or manual correlation required. That data includes signals on bot detection, VPN usage, browser tampering and visitor behavior. Tunde writes a request such as "Show me bot traffic from the last hour." The listing says that Claude then queries his Fingerprint workspace and returns insights in seconds.